The README of Verifiable React, the todo sample in anthropics/cwc-workshops, suggests an exercise with an AI agent or Playwright. With `bun run dev` running, the instruction to give is: "Open `/verify`, run `window.__verify.manifest()`, pick a unit, navigate to its route, and confirm `window.__verify.current().verdict === 'PASS'`." The next step is to break something, for example by removing `data-verify-total` from `TodoApp.tsx`. The `dom-contract` and `counts-add-up` checks then fail with a precise diagnosis in the dashboard, in `bun run verify` and at `window.__verify`.